**What do I have to install before Claude Code agent team teammates can each get their own pane?**

Split-pane mode for agent teams, an experimental Claude Code feature, needs one of two setups. Prepare whichever one you'll run Claude Code in.

- **tmux**: install it with your system's package manager.
- **iTerm2**: install the `it2` CLI, then turn on the Python API under **iTerm2 > Settings > General > Magic > Enable Python API**.

You might see a setup prompt for `it2` in iTerm2. Choose **Install it2 now** there, and the panes open in your iTerm2 window.

Installation alone doesn't switch the display. Teammates keep running in-process, inside your main terminal, until you change the `teammateMode` setting, for example to `"auto"` in `~/.claude/settings.json`.